**Upload returned, scan result isn't in yet. What polling interval is sensible?**

Thirty seconds. Uploads through the Claude Enterprise Plugins API don't wait for the content scan, which runs in the background, so re-read the version:

```
GET /v1/organizations/plugins/{plugin_id}/versions/{version}
```

Look at `content_scan` first. If it's `null`, the version wasn't scanned and you have nothing to wait for. Otherwise repeat the request every 30 seconds and stop once `content_scan.status` shows something other than `processing`.

Expect most scans to finish in roughly 1–2 minutes. The API itself puts no time limit on a scan, so your loop needs its own exit; 15 minutes is a reasonable cutoff.